**Q: Our gateway exposes a model as `claude-sonnet-latest`, which Claude Code doesn't recognize. Can I tell Claude Code what context window to use for it?**

Yes, with `CLAUDE_CODE_MAX_CONTEXT_TOKENS`. Claude Code 2.1.325 (November 13, 2026) widened what that variable covers: it also began setting the context window for model IDs that Claude Code doesn't recognize, provided the ID starts with `claude-`. A gateway alias named `claude-sonnet-latest` was the example given in the release, so your case fits. Note the prefix condition, because this change was described only for unrecognized IDs beginning with `claude-`, and it arrived in 2.1.325, so confirm your version with `claude --version`.